**Briefing: questions and answers about the Floot plugin for Claude**

*What is Floot?*
It is a Claude marketplace plugin with which Claude builds and launches websites and mobile apps.

*Does Floot sell AI credits for the building?*
According to Floot's listing, the user buys none. Claude does the building, and it runs on the Claude subscription that the user already has. The listing's wording is: "Claude does the building with your existing Claude subscription, so you don't buy any AI credits from Floot."

*Can the user see the app before it is published?*
Yes. Floot says a live preview keeps updating as Claude works. Publishing is left to the user, who does it once the app looks right.

*Which tools deal with data?*
Floot says every project comes with a database. The plugin's database and resource tools include these four:

- `execute_sql`
- `query_database`
- `pull_database_schema`
- `provision_resource`

*Is there a tool for images?*
The tool list has an entry named `generate_image`.

*What else is on the tool list beyond files, data and publishing?*
Besides `generate_image`, it includes `fetch`, `get_current_context`, `get_guide` and `get_guides`. The last two differ only by a final letter, and both appear as tools of their own.